**Reviewing edits across several repositories in Claude Code on the web**

When one cloud session spans more than one repository, a reviewer needs to know which repository a change belongs to. From December 1, 2026, comments left on a diff usually passed that information to Claude, and the repository could be seen by name and switched in the Changes pane. Claude Code 2.1.334 brought this improvement to Claude Code on the web.